While a credit union debates which team owns its chatbot research, a developer is told to blank the team label on that claude.ai project "for a week or two" and fill it in afterward.

Blanking is easy with Claude Enterprise project tags (Admin API in beta for eligible organizations). An update that sends `null` for a tag key, the category's name, takes that tag off the project. In Python, `null` is written `None`:

```python
import anthropic

client = anthropic.Anthropic()

client.beta.organization.apps.projects.tags.update(
    "claude_proj_01KGp4eZNug9ri4kE35RSppq",
    tags={"team": None},
)
```

The cost of the blank period is lasting, though. Usage that occurs while the project has no value for `team` stays untagged in reports, even after the tag is set again. If people keep working in the project during the debate, leaving the present value in place avoids the gap. Once the owner is decided, one update with the new value replaces the old.